Explaining in every new chat that grant files are on the shared drive and gifts are in the donor database gets repetitive. In Claude for Nonprofits, that repetition ends once a records map is saved, because the plugin's other skills consult the map first and only then ask about a location. The /where-things-live skill in Claude Cowork creates it, given memory turned on and a task running in the cloud. A request can be this simple: "I want to stop explaining where our records are in every chat. Can you ask me about each kind of record and put my answers in a map?"